Something else can change or remove a Slack channel after a request has set it up for Claude Tag and before that request's `settings` are stored. When this happens, the beta Set Up Slack Channel endpoint keeps no part of `settings`. The caller learns of it through a response with HTTP status 409 whose `error.details.error_code` reads `slack_channel_set_up_settings_conflict`.